**The curl response for a Claude model is JSON, so in the Python SDK I can index the result like a dictionary, right? Something like `m["max_tokens"]`?**

No. The raw HTTP response of the Claude Models API is JSON, but the Python SDK hands you a model object whose fields are all typed attributes. Bracket access raises `TypeError`. That holds for every field, and `capabilities` is no exception, so use dots throughout:

```python
m = client.models.retrieve("claude-opus-4-8")
m.max_tokens                           # correct
if caps := m.capabilities:
    caps.structured_outputs.supported  # correct
```

The `if` is needed because `capabilities` itself can be `None`.